Two blanks remain in an infrastructure request from a bike-share operator's developer, who needs an Amazon S3 bucket for safeguards on an internal Claude rebalancing assistant: the region, and any dependencies on the AWS organization's administrators.

For Enterprise Frontier Safeguards (EFS), in beta on Claude Platform, the bucket goes in one of the supported AWS regions, and Anthropic's recommendation is `us-east-1`.

The dependency concerns resource control policies (RCPs). Anthropic reads and writes the bucket, so if the operator's AWS organization uses RCPs to block outside accounts, Anthropic's AWS account needs an exception. The developer finds out whether such policies exist and, if they do, requests the exception early instead of on the day of setup.